**Q: Claude Tag filed tickets from this morning's call. Can the team just start working on them?**

Do a review first. Before anyone picks up a ticket that Claude Tag created from a call transcript, read the action items alongside the transcript itself and confirm that they match what was said. Look at owners and dates in particular.

If an owner or a date is wrong, correct it in the thread where Claude posted the notes. A plain reply from anyone in that thread is enough, and Claude changes the ticket and the published notes page to agree with the correction.